**Phase 8 (Output) of earnings-preview-single**

Phase 8, titled Output, is the delivery step of the earnings-preview-single skill in the S&P Global plugin of Anthropic's financial-services repository. It has three steps. Claude writes the complete HTML report to `earnings-preview-[TICKER]-YYYY-MM-DD.html` in the current working directory. Next it opens the file in the browser with this command:

```
open earnings-preview-[TICKER]-YYYY-MM-DD.html
```

Finally, Claude tells the user that the file has been created and summarizes the key findings.